Two to three key educational points about the codebase or implementation go into each insight block, framed by a starred header above and a plain horizontal line below:

```
`★ Insight ─────────────────────────────────────`
[2-3 key educational points about the codebase or implementation]
`─────────────────────────────────────────────────`
```

This layout is the one that Anthropic's learning-output-style plugin has Claude use when it comments on implementation choices, in addition to the plugin's interactive learning requests.